Before she approves engineering time, a product manager at a travel startup wants to know whether the standard for interactive screens over the Model Context Protocol (MCP) is still a sketch or has a settled release. Her notes from late 2025 describe it only as a proposal.

The standard is MCP Apps, the official extension for interactive user interfaces over MCP, and her notes need two later dates. The initial stable MCP Apps extension specification was published on 2026-01-26. Two days later, on 2026-01-28, SEP-1865, the foundational proposal for MCP Apps, was marked Final. She can put both dates in her planning memo and send her engineers to the specification in the GitHub repository modelcontextprotocol/ext-apps. The MCP Apps Working Group's charter of 2026-05-21 listed further specification and SDK evolution as In Progress.